A Linux administrator at a university runs the department's Claude Code session host as a service on a plain VM. She expects the pause between relaunches to lengthen when it keeps failing, but it stays the same every time.

That is the default for systemd. When a runner for a Claude Code self-hosted environment (public beta on Team and Enterprise plans) runs as a systemd unit with `Restart=always`, systemd by default waits the same `RestartSec` before every restart. It does so after a failed start, where the runner exits seconds after starting, and after a normal exit, such as when the runner has finished its sessions and drained.

She should choose a `RestartSec` value that suits both cases. She should also alert on the unit's restart count, because a failed start repeats until someone reads the runner's output and fixes the cause.